**Usage credits on paid Claude plans: how included limits and pay-as-you-go fit together**

A paid individual Claude subscription (Pro, Max, or Ultra) comes with a quantity of included usage, and that quantity is bounded by limits that refill on a schedule. Most paid plans have two of them: a session limit, which resets every five hours, and a weekly limit, which resets once a week. Ultra is the exception to the first, because verified Ultra accounts have no five-hour limit, although the Ultra plan does have a weekly one. Max and Ultra add a separate weekly limit for Fable, also reset once a week.

Usage credits are an optional balance, purchased in advance, that covers work beyond those limits. Without them, a subscriber who reaches a limit is blocked. With them enabled, the subscriber moves to consumption-based pricing at standard API rates and carries on. The money spent this way is not part of the subscription fee; it appears as additional charges on the bill.

Fully using any one included limit is enough to trigger the switch. It can be a five-hour session limit, the weekly limit, or, on Max and Ultra, the Fable weekly limit. From that point requests run on usage credits and keep working until one of two things happens: the monthly spend limit is reached, or the balance runs out while auto-reload (automatic repurchasing of credits) is turned off.

Spending credits leaves the reset schedule alone. A Pro subscriber who exhausts a session limit and continues on credits will see that limit reset on its usual five-hour cycle, and the weekly limits still reset once a week.